**Unquoted strings or untouched response bytes in `ant`**

Two separate needs lead to two separate options in the `ant` CLI for the Claude API. A developer who wants a string result printed without its surrounding JSON quotes, as with `jq -r`, passes `--raw-output`. Someone who wants the response body's JSON bytes as raw output, without automatic pagination, passes `--format raw`. The second choice is also how a `--transform` expression on a list endpoint gets evaluated against the pagination envelope, since a list transform otherwise runs on every item individually.